The narration for chapter 3 is finally ready in an audiobook studio's assistant, but Claude closed its turn minutes ago with "I'll publish once it's done." The developer's workaround was to invent a filler line, "Please continue," to restart things.

No filler is needed with async tools on the Claude API. The narration call was first answered with a running result, so after the `end_turn` response the application resumes by sending a `user` message that holds the late result, which is the call's output. The result can be the whole message, unless Claude's last response was empty:

```json
{
  "role": "user",
  "content": [
    { "type": "tool_result", "tool_use_id": "toolu_01", "content": "Job 12 finished: chapter 3 narrated." }
  ]
}
```

Claude may respond with tool calls or end its turn again. If it calls the publishing tool, this message doesn't count as the user's approval of that risky call; the application enforces approval in its own code.